**The agent's wait: what starts it and what ends it**

The wait in a Claude Managed Agents session with async tools (beta) follows two kinds of response: one that does nothing but start scripts, and one that uses no tool. Four events can end it:

- A script gives output.
- A script ends.
- A message arrives.
- A call becomes an MCP Task, which can also end the wait.

No wait occurs if the response that starts scripts is cut off, or if a script fails to start. The agent continues immediately in both cases.